`model_id` is the only path parameter of the Claude Models API's Get a Model endpoint, `GET /v1/models/{model_id}`. Its type is string, and it selects the model to retrieve. Two kinds of value are accepted: a model identifier, such as `claude-opus-5-5`, or a model alias. In this curl request, the shell variable `$MODEL_ID` fills the parameter:

```bash
curl https://api.anthropic.com/v1/models/$MODEL_ID \
    -H 'anthropic-version: 2026-10-21' \
    -H "Authorization: Bearer $ANTHROPIC_API_KEY"
```